The request "Check a model's effective mode and allowed modes", described in AWS's data retention guide, exists only on Amazon Bedrock's `bedrock-mantle` endpoint. During zero data retention (ZDR) setup for end customers, it can fail to find a model that you use. One possible reason is that Amazon Bedrock offers the model only on the other endpoint, `bedrock-runtime`. A model in that situation is tested for ZDR later, once the account's retention mode has been set to `none`.